**Memo to product teams: what to look at when we switch to Claude Opus 4.8**

Next sprint our Claude API traffic moves from Claude Opus 4.7 to Claude Opus 4.8. Please read the four points below.

**No rewrite is planned.** Claude Opus 4.8 performs well on existing Claude Opus 4.7 prompts without changes. Spend the time on effort instead. This parameter trades intelligence against token spend, and it is likely to matter more for this model than for any prior Opus, so experiment with it actively.

**Check your requests for thinking.** With Claude Opus 4.8, thinking stays off until a request explicitly sets `thinking: {type: "adaptive"}`. Any feature that should use adaptive thinking must include that setting.

**Expect response length to follow the task.** Claude Opus 4.8 does not default to a fixed verbosity. It estimates how complex the task is and calibrates to that, which usually means shorter answers to simple lookups and much longer ones to open-ended analysis. Features that depend on a particular style or amount of output, such as the dashboard's summary cards, might need their prompts tuned.

**If output runs long, tighten it in the prompt.** This wording is a starting point:

```text
Provide concise, focused responses. Skip non-essential context, and keep examples minimal.
```

When you notice a specific kind of verbosity, over-explaining for instance, add an instruction aimed at it. Prefer showing Claude Opus 4.8 a reply with the concision you want. Positive examples of that kind tend to be more effective than negative examples or instructions about what not to do.